A developer who wants to see how well Claude handles a set of tool definitions across a whole file of tasks can get the answer from one Python call. The inputs are the location of an XML file of tasks and the list of tool definitions to test. The output is a report string covering every task. In the Claude Cookbook "Tool evaluation" notebook (September 10, 2025), that call is `run_evaluation`, whose signature is `run_evaluation(eval_path: str, tools: list[dict[str, Any]]) -> str`.

```python
report = run_evaluation(eval_path="evaluation.xml", tools=tools)
```